**Seeing when an end user deleted a project**

If an end user has deleted a project, the Claude Compliance API's project details response (`GET /v1/compliance/apps/projects/{project_id}`) gives the moment of deletion as a date-time string; in other cases the value is null. Projects whose conversations are remote sessions, those with `is_coordinated` set to true, never show a deletion time there, since the value stays null for them. The field to read is `deleted_at`.